Claude Opus 5.6 was offered on these platforms when it launched on December 21, 2026:

- Claude API
- Amazon Bedrock (`bedrock-runtime`)
- Claude Platform on AWS
- Claude Models on Google Cloud (Anthropic managed)
- Claude Models on Google Cloud (Google managed)
- Claude in Microsoft Foundry

The model requires 30-day data retention unless an organization is eligible to use it with zero data retention (ZDR). Organizations on ZDR or on a cloud platform were told to check that they meet this requirement.